**`thinking_mismatch_allowed`**

`thinking_mismatch_allowed` is a `type` in the Claude API's `input_transformations` array (beta header `thinking-binding-controls-2026-08-01`), and it comes with the reason `prefix_binding_mismatch`. It marks a thinking block that failed the prefix check, meaning the content before it differs from what it recorded, but that Claude read unchanged anyway. The block is billed. You will see this type only on some models, and only on requests that leave `thinking.block_binding.prefix_mismatch_behavior` unset. The mismatch is still yours to fix.